**Q: What areas does a code modernization effort actually cover, according to Anthropic?**

Three. Anthropic's Code Modernization Playbook calls them the three pillars of code modernization, and says that teams who modernize successfully tend to focus on them as interconnected changes:

1. **Architecture transformation** concerns how systems are structured, such as a move from monolithic, on-prem structures to microservices and cloud-native patterns.
2. **Technology stack modernization** concerns what technologies power those systems, with outdated languages and frameworks giving way to modern alternatives.
3. **Development practice evolution** concerns how people work with the systems, as waterfall methodologies turn into continuous integration and continuous deployment pipelines with automated testing.